**Q: Do I need to set up my Claude skill again in each Project?**

No. A skill, meaning a packaged procedure that Claude applies for you, is created once and is then available in any conversation. That includes regular chats and chats inside Projects. It activates automatically when you reference it, regardless of where you're working.

This differs from context uploaded to a Project, which exists only in that Project's workspace. A report-format skill, for example, works both in a fresh chat and inside your product launch Project.

Skills are offered on Free, Pro, Max, Ultra, Team and Enterprise plans and need Code execution and file creation turned on. On Team and Enterprise plans, an organization Owner controls that setting and Skills.